**The demonstration library in "Tool search with embeddings"**

"Tool search with embeddings", a Python recipe in the Claude Cookbook, demonstrates semantic tool search on a library of 8 tools. They fall into two categories, Weather and Finance. The set is small purely for clarity of demonstration and does not reflect a limit of the pattern. The same semantic search approach scales without modification to libraries of hundreds or thousands of tools, such as those a production Claude application might manage.